**Block the request, Allow the request and Shadow mode as Mode options**

**Block the request** and **Allow the request** are the two failure policies offered by **Mode**, under **Failure handling**, in Claude Enterprise Inference hooks. They apply while the AI security server is unreachable or its verdicts time out. With **Block the request**, inference stops because no verdict can be delivered, which is failing closed. With **Allow the request**, the request continues to the model uninspected, which is failing open. **Shadow mode** appears third in the same dropdown menu but serves as a rollout tool, not as a failure policy.